The SDK adapter layer, in the iOS architecture guide of the Zoom plugin's Meeting SDK skill, is made of MobileRTC service wrappers. It is the third of the four layers that the guide lists for an iOS Zoom Meeting SDK app, placed after the meeting orchestration layer and before the backend signature/token service. The Zoom plugin is a partner-built Claude plugin in Anthropic's knowledge-work-plugins repository.